A CFO's executive assistant is asked to write a short note on what else Claude can reach in the company's finance platform besides the main tables. The tool list on the Datarails FinanceOS connector's marketplace page gives her the answer. Alongside its data and aggregation tools, it includes these eight:

```
get_currency_rates
list_xl_functions
list_filebox
list_company_profile_sections
get_company_profile_sections
get_org_users
get_connector_status
get_workflow_guide
```

Several line up with features the listing describes: currency rates with FX lookups, list_xl_functions with DR.GET Excel functions, list_filebox with the filebox, the two company profile tools with the company profile, and get_org_users with the org structure. The last two concern the connector's status and a workflow guide. She can add that the connector is read-only.